Mei, a growth analyst for a fitness app, keeps her usage data in Mixpanel. A colleague at another company uses Amplitude, and the two are checking whether each of their tools fits an assistant that tracks product metrics.

In Anthropic's product-management plugin, found in the knowledge-work-plugins repository, both tools belong to the `~~product analytics` category. That placeholder refers to whatever analytics tool the user connects. The plugin includes MCP servers for two products here, Amplitude and Pendo. An MCP server is the connector between the plugin and an outside tool. Mixpanel, Heap and FullStory are named as other options.

Her colleague's Amplitude is among the included servers. Mei's Mixpanel is one of the other options, and she would connect an MCP server for it, since any MCP server in the category works with the plugin's category-based workflows.